**Q: I stored an environment variable credential in a vault and made a typo in the secret's name. Can I fix that with a Claude API update while I rotate the value?**

You can rotate the value, but the name can't be corrected this way, because `secret_name` is immutable. On the beta Update a Credential endpoint (`POST /v1/vaults/{vault_id}/credentials/{credential_id}`), an `auth` object with `type: "environment_variable"` accepts three optional fields. `secret_value` replaces the stored secret and must be 1 to 4096 characters with no control characters. `injection_location` updates where the secret is substituted. `networking` sets a new networking scope, which replaces the stored one as a whole.

```json
{
  "auth": {
    "type": "environment_variable",
    "secret_value": "NEW_SECRET_VALUE"
  }
}
```